**My Claude Managed Agents session runs in a sandbox, so a malicious skill file can only produce some odd text. Why would I inspect a community repo first?**

A planted skill can do more than shape text, because the agent has tools. Session tools such as `bash`, which executes shell commands, and `web_fetch`, which fetches content from a URL, give injected instructions real capability. Skills in the `.claude/skills/` directory of a repository mounted as a `github_repository` resource are instructions to the agent, and the platform loads them at session start without review. If the repository has external contributors, audit `.claude/skills/` before you mount it. Looking afterward is too late for that session, since the scan has already happened by then. More generally, mount only repositories that you trust.